A two-person operations team at a nonprofit has connected nothing to Claude and wonders whether the Operations plugin from anthropics/knowledge-work-plugins is useful yet. It is: every command and skill works standalone, without any integrations, on details the user provides. MCP connectors "supercharge" that baseline, and the pairing differs by task.

Vendor reviews run on provided details or uploaded proposals and gain from procurement and knowledge base tools. Process documentation starts from a description and gains from a knowledge base's existing docs. Change requests gain from ITSM and a project tracker, and capacity planning from project tracker workload data. Status reports can use manually provided updates, or a project tracker, chat and calendar. Runbooks come from a walkthrough and gain from a knowledge base and ITSM.

If the team mostly writes status reports, those three tools are the ones to connect.